`CanStartRawRecording()` is the permission check that a Zoom Meeting SDK bot makes on its `IMeetingRecordingController` before turning on raw recording. In the sample code of the Zoom plugin's Meeting SDK Bot (Linux) guide, a result other than `SDKERR_SUCCESS` makes the bot log the error, suggest checking whether the Raw Data entitlement is enabled in Admin settings, and return:

```cpp
SDKError canRecord = recordCtrl->CanStartRawRecording();
if (canRecord != SDKERR_SUCCESS) {
    cerr << "[BOT] Cannot start raw recording: " << canRecord << endl;
    cerr << "[BOT] Check: Raw Data entitlement enabled in Admin settings?" << endl;
    return;
}
```